# Worked example: a valuation slide under the pptx-author skill

Suppose Claude is running headless with the pptx-author skill from Anthropic's financial-services repository and needs a valuation slide whose figures come from a workbook at `./out/model.xlsx`.

**Choosing the starting file.** The skill says to use the firm template when one is mounted at `./templates/` and default layouts otherwise. In this case a template is provided, so the `python-pptx` script opens it. Without one, the line would read `prs = Presentation()`.

```python
from pptx import Presentation
from pptx.util import Inches, Pt

prs = Presentation("./templates/firm-template.pptx")

slide = prs.slides.add_slide(prs.slide_layouts[5])    # title-only
slide.shapes.title.text = "Valuation Summary"
# ... add tables / charts / text boxes ...

prs.save("./out/pitch-<target>.pptx")
```

`Presentation` comes from `pptx`, while `Inches` and `Pt` come from `pptx.util`. The slide is created from `prs.slide_layouts[5]`, the title-only layout, and the deck is saved under `./out/`.

**Filling in the numbers.** At the point marked by the comment, Claude adds the slide's content. The skill requires every number to trace to the model, so each figure taken from `./out/model.xlsx` gets a footnote that identifies its sheet and cell.

**Adding the chart.** Assume fidelity matters for this slide's chart. Under that condition the skill prefers an embedded PNG rendered from the model over a native pptx chart, so Claude renders the image from the model and places it on the slide before saving.